**Developer, admin, owner, primary owner: roles for a person's credential**

Developer, admin, owner and primary owner are the four organization roles that let a person's credential create or manage user profiles on Claude Platform. A user profile is the per-end-customer record made with `POST /v1/user_profiles`. The person must hold the role in the organization, and the credential is an access token with the `workspace:developer` scope. An Admin API key isn't required. This role rule concerns creating and managing user profiles; sending an existing ID only takes a credential from that organization that can call the Messages API.